The Dragonboat plugin for Claude exposes nine search tools, the largest group in its tool list. Each name begins with `search_` and ends with its subject: capabilities, customer requests, metadata, objectives, portfolio history, portfolio items, solution requests, timeframes or user views. The marketplace listing gives these identifiers:

```
search_capabilities
search_customer_requests
search_metadata
search_objectives
search_portfolio_history
search_portfolio_items
search_solution_requests
search_timeframes
search_user_views
```